**Decision Guide: Recording a Shop-Floor Number During Onboarding**

Group 7 of the onboarding interview in Anthropic's Claude for Manufacturing plugin gathers a capability profile and machining data. How the skill tells Claude to treat an answer depends on what kind of number it is.

**Is it a tolerance?** Ask for the tightest tolerance that the plant has demonstrated for each process, and not an aspirational one, because work is declined on this figure. It belongs to the capability profile, together with materials routinely run and explicitly not run, in-house and outside processes, the size envelope, and certifications with expiry dates where relevant. The `customer-inquiry-intake` skill uses the profile for its manufacturability check and bid/no-bid recommendation. If the group is missing, that recommendation is constraint-free and has to say so.

**Is it a setup or tool-change time?** Record it under its machine class, along with the class's work centers and cell, using hours for setup and minutes for tool changes. Ask whether the figure was measured or is a best guess.
- A measured figure is recorded as `measured`.
- A best guess is recorded as `assumed`. It is still used, and it is named whenever it drives a variance.

These figures feed the hours ladder of the `quote-build` skill when a part has no current routing.

**Is it cutting data?**
- If the plant keeps values, capture surface speed (SFM) and chip load (inch per tooth) for each material and tool class.
- If the values live in a Fusion tool library, record the library's name.
- If an estimator offers a ballpark, mark it `assumed`; it never counts as plant data.
- If the plant keeps none, hours from a drawing are labelled as library defaults until it does.